**Review checklist for a Claude API client**

A reviewer can use these four questions on an application that sends images, offers tools and streams its output. The expected behavior comes from the evaluation set of the Claude Cookbook guide on retrieval augmented generation, dated July 2, 2024 and written for Claude 3-era models.

1. **Are images prepared correctly?** At that date, an image travelled inside the API request in base64 encoding. The supported formats were JPEG, PNG, GIF and WebP, so an upload form should be checked against that list.

2. **Does the client act on `tool_use`?** When a Claude 3-era model determines that a tool can help with a query, it builds a tool use request, and the response's `stop_reason` is `tool_use`. The work then passes to the application, which must extract the tool input, run the tool client-side and return the results to Claude. A client that treats this response as the final answer skips those steps.

3. **Are streamed deltas assigned by `index`?** A delta is a piece of streamed content, and its `index` says which content block it belongs to. The same value can recur across consecutive deltas.

4. **Is overload recognized in both modes?** Under high usage, a streaming response may contain an `overloaded_error` event. The non-streaming counterpart is HTTP status 529. Error handling that looks only for the status code overlooks the streamed event.